The validation failure branch of the Client ID Metadata Documents flow in Model Context Protocol (MCP) version 2026-07-28 ends in an error. After fetching the client's JSON metadata and finding that validation does not pass, the authorization server returns an error response to the user with `error=invalid_client` or `invalid_request`. The checks involved cover the `client_id` match, the `redirect_uri`, the document structure and an optional domain trust policy.